**Q: If I ask Claude to model a deal, do I have to gather all the numbers by hand first? And will I get a real spreadsheet or just a written summary?**

You don't need to collect everything manually, and the result is a working spreadsheet. First, connect Claude to your data platforms: browse the connector library in your settings and enable tools such as S&P Global, Daloopa, and Box. Next, point Claude to the deal you're evaluating, being specific about its parameters, key questions, and timeline. Claude then returns working spreadsheets for your financial analysis. You review the assumptions and edit the model directly in Excel, with its formulas intact.